**Q: Where's the setting to create a password for my Claude Console account? I assumed every account had one and I'd like to save it in my password manager.**

That setting doesn't exist. At this time it isn't possible to create a dedicated password for a Claude Console account. You log in with one of two methods instead: "Continue with Google," which uses your Google email address and Google password, or "Continue with email," which sends a login link in a message titled "Secure link to log in to Claude Console." Members of an organization that has configured single sign-on (SSO) for the Console are redirected to their SSO provider when they try to log in.